Anton's configuration server tells every Windows PC to use the system's SSH program, yet engineers who connect right after launching Claude Desktop sometimes get the app's own client.

The gap is at startup. When the configuration from a bootstrap server, which delivers settings to Claude Desktop, hasn't loaded yet at this launch, an SSH remote session can use the built-in client. This case is temporary and doesn't keep a new host on that client.

If the bootstrap response sets `sshTransport` to `system-openssh`, Anton sets the same value in the registry too, so that it applies before the response loads. He keeps it in both places, because an available bootstrap response replaces the registry values of `sshTransport` and `sshClientPath`, even if it leaves the keys out.